Response codes from a Claude Managed Agents (beta) webhook endpoint lead to one of three outcomes. Any `2xx` acknowledges the event. A `3xx` disables the endpoint on the first attempt and is never retried. Other failures count against the endpoint, and Anthropic tries again. Attempts are capped at three in total for each endpoint and event, separated by jittered exponential backoff between 5 and 120 seconds.